**Q: Where do I look up the runs of Managed Agents deployments? I expected `client.beta.deployments.runs`, but TypeScript doesn't offer it.**

Deployment runs are not nested under deployments. The Anthropic TypeScript SDK exposes them as a top-level beta resource, `client.beta.deploymentRuns`, with two methods:

```ts
// GET /v1/deployment_runs/{deployment_run_id}
client.beta.deploymentRuns.retrieve(deploymentRunID, { ...params })

// GET /v1/deployment_runs
client.beta.deploymentRuns.list({ ...params })
```

`retrieve` takes the run's ID first and returns one `BetaManagedAgentsDeploymentRun`. `list` takes only the parameters object, with no positional ID, and returns `BetaManagedAgentsDeploymentRunsPageCursor`. The SDK property is camelCase (`deploymentRuns`), while the URL segment uses an underscore (`deployment_runs`). Both methods are GET requests.